**Will a strict sandbox setting stop cloud sessions?**

Owen administers Claude Code for an engineering team and has `sandbox.failIfUnavailable` in the team's settings. When developers began working in the browser and scheduling jobs in the cloud, he wondered whether that setting would stop their sessions from launching, and he considered keeping a separate configuration without it.

He does not need one for that purpose. Claude Code 2.1.325 (November 13, 2026) changed three kinds of session to start despite `sandbox.failIfUnavailable`: Claude Code on the web, cloud scheduled tasks and Cowork cloud sessions. The reason given was that the hosted container has no command sandbox. Owen should also read this the other way: a successful start in one of those three places does not mean that commands there run inside a command sandbox.